Joaquín oversees developer tools for a bank on a Claude Enterprise plan. He disabled a model in the claude.ai admin console, and it vanished for most staff, but a team running Claude Code through Amazon Bedrock can still select it.

The console control, called organization model restrictions (Claude Code v2.1.187 or later), reaches only sessions on the Anthropic API and LLM gateway deployments. It doesn't cover sessions with a gateway credential, with company sign-in, or on any other provider. For those, the admin uses `availableModels`, the allowlist of named models in managed settings:

```json
{
  "availableModels": ["sonnet", "haiku"]
}
```

Where both mechanisms are present, they combine. A model can be selected only if `availableModels` permits it and the organization hasn't restricted it. For Joaquín's Anthropic API users, listing a model in `availableModels` won't restore one he disabled in the console.